**Q: Am I right that `/explore-data` doesn't give one big query for row counts across every table, and you run a count on each table instead?**

That's right. The `/explore-data` skill of Anthropic's Data Analyst plugin handles row counts for all tables with what it calls a general pattern, and the instruction is to run it per table:

```sql
-- Row counts for all tables (general pattern)
-- Run per-table: SELECT COUNT(*) FROM table_name
```

You substitute each table's name for `table_name` and execute the statement once for every table you want counted. This pattern differs from the skill's other three schema exploration queries, which list tables, column details and table sizes and are each labeled PostgreSQL. All four are meant for use when a data warehouse is connected.